**Q: srt-proxy won't start once I add `--parent-proxy`. I suspect it wants a CA passed in as well. Is that it?**

That is one of two likely causes. In Anthropic Sandbox Runtime's `srt-proxy`, `--parent-proxy` needs `--ca-fd`, the file descriptor that supplies the TLS-termination CA (a PEM private key and certificate). Without it every request would be refused, so the proxy does not start. The other cause is the runtime. On Bun, `--parent-proxy` needs version 1.4.4 or later, and for a compiled executable the version that counts is the Bun that built it. Under an older Bun the proxy refuses to start with this flag and exits with code 2.